Scapegoat, a plugin for Claude, comes with a guard that refuses any edit that crosses one of its hard lines. The hard lines are the plugin's fixed rules, and its marketplace listing gives "test first" and "nothing silent" as examples. Alongside that guard, the listing describes a check that no change ends without a commit message and a tag.